**Can we strip OAuth off our private MCP servers once they sit behind a tunnel? It seems redundant.**

Keep it. An MCP tunnel on Claude Platform (research preview) carries encrypted traffic to your upstream Model Context Protocol server, but it never authenticates to that server. Setting up OAuth on every MCP server falls to your organization, and that layer is what guards against unauthorized use of MCP tools by traffic the tunnel has already authenticated.

Server credentials are independent of the tunnel. If a server expects an OAuth or bearer token, provide it just as you would for any other MCP server, whether the caller is Claude Managed Agents or the Messages API. In the Messages API's MCP connector, the option for this is `authorization_token`.